**Q: Comparing hosting choices for Claude in Microsoft Foundry. Does either one rule out zero data retention or take Anthropic's terms out of the picture?**

Neither does. Claude in Microsoft Foundry comes with two hosting options, named Hosted on Azure and Hosted on Anthropic. Whichever you pick, Anthropic's data use terms apply to the calls, and Microsoft's terms also apply to your use of Foundry.

Legacy zero data retention (Legacy ZDR), one of the data handling arrangements that Anthropic offers, is likewise available under both options. The conditions are the same in each case: the customer must be eligible, has to request it, and needs Anthropic's approval. Send the request to your Anthropic account team or your Microsoft seller. Legacy ZDR stays off until Anthropic enables it for your Azure subscription.